**Nondeterminism in Claude agent evals**

Nondeterminism in Claude model outputs means that an identical agent configuration can finish with a different pass rate and a different cost per task from one run to the next. Pass rate is the share of eval tasks answered correctly, and cost per task is the total API spend divided by the number of tasks. A cost optimization audit of a Claude API agent should therefore run many parallel trials and base its decisions on a representative distribution of results, since a single sample can mislead.